**Apollo connector for account briefs in Claude Cowork: required or not?**

And what does it add?

**Answer:** It is optional. You can do account research in Claude Cowork without it, using other connectors such as Salesforce and Google Drive. A connector is what lets Claude work directly with one of your tools, and you add one per tool you want Claude to use.

When you do connect Apollo, it pulls firmographics, contacts and recent signals for the account. The practical effect is on the top of the one-page brief, which then opens with who is in the room. You control permissions and access for Apollo, as you do for the other tools you connect.